# Troubleshooting: checking MCP prompts from the CLI

This entry applies to the Python MCP (Model Context Protocol) client built in the Claude Academy course on Claude with Google Cloud's Vertex AI. Its command-line interface (CLI) is the place to test prompts once they are implemented.

**Expected behavior.** Typing a forward slash displays the MCP server's available prompts as commands. Picking one, such as "format", leads to a request for values for any required arguments, for example which document to format.

**If the slash shows no prompts,** compare the client's listing method with the working version. It should await `list_prompts()` on the session and return the `prompts` field of the result:

```python
async def list_prompts(self) -> list[types.Prompt]:
    result = await self.session().list_prompts()
    return result.prompts
```

**If a command appears but the outcome is not what you expected,** go through the four stages of a run and find the first one that differs:

1. The system retrieves the prompt with your arguments interpolated, meaning your chosen values are placed into its text.
2. The complete prompt is sent to Claude.
3. Claude executes any tool calls that are necessary to fulfill the request.
4. The formatted result comes back.

The first stage depends on the arguments you chose at the CLI reaching the server. The third stage is conditional: tool calls occur when the request needs them. For the "format" command, a successful run ends with the selected document rewritten in Markdown.